The idea of MCP sub-communities called "Working Groups" and "Interest Groups" entered the Model Context Protocol (MCP) through the proposal SEP-994. Four questions about them were then answered formally: their purpose, their creation, their governance and their retirement. The proposal that answered those questions was SEP-1302, created 2025-08-05. So SEP-994 introduced the notion and SEP-1302 defined it, with later changes not reflected in the finalized text.